A developer who moves between Zoom's two SDKs meets different entry points and different names for the objects that expose features. In the Meeting SDK, audio features come from a controller, obtained with `GetMeetingAudioController()`, and navigation begins at `IMeetingService`. In the Video SDK, the matching object is called a helper, obtained with `getAudioHelper()`, and navigation begins at `IZoomVideoSDK`. This comparison appears in the Windows Video SDK singleton hierarchy guide of the partner-built Zoom plugin, kept in the anthropics/knowledge-work-plugins repository.